# Budget request: monthly spend on Claude Opus 5.6 or Claude Sonnet 5.6

**Workload.** A documentation pipeline uses 50 million uncached input tokens and 10 million output tokens a month.

| Option | Input | Output | Total |
| :-- | :-- | :-- | :-- |
| Opus 5.6 ($4 / $20 per MTok) | $200 | $200 | $400 |
| Opus 5.6, Batch API | $100 | $100 | $200 |
| Sonnet 5.6 ($2 / $10 per MTok) | $100 | $100 | $200 |
| Sonnet 5.6, Batch API | $50 | $50 | $100 |

MTok means a million tokens. Batch API requests are discounted 50% on input and output, so batched Opus 5.6 costs the same here as Sonnet 5.6 at base price.

**What separates the models.** Sonnet 5.6 is half the price and carries a Fast latency rating, while Opus 5.6 is rated Moderate. Both have a 1M-token context window, 128K max output, adaptive thinking that is always on, `medium` default effort and an October 2026 reliable knowledge cutoff.

**Prompt caching, a separate line.** A second, non-batched service on Opus 5.6 writes 2 million tokens to the cache and reads 40 million back. Writes cost $5 per MTok for the 5-minute cache ($10) or $8 for the 1-hour cache ($16). Reads at $0.20 per MTok add $8.

**Caution for future revisions.** The read price is 5% of base input on Opus 5.6, Opus 5.5, Sonnet 5.6 and Sonnet 5.5. It is 2.5% on Claude Fable 5.2, Fable 5.1, Mythos 5.2 and Mythos 5.1, and 10% on other models. The line must be recalculated if the model changes.